Teams that run experiments and want to analyze their performance, look over behavior insights, or manage testing campaigns without leaving Claude have a plugin for that work in the Claude marketplace. The plugin is Wingify. Its own marketplace pitch presents it as a means of optimizing digital experiences from inside Claude and promises to "supercharge your CRO workflow."